**Q: I came across something called Bubble Letter Generator while browsing add-ons for Claude. What is it, and what can I give it to work with?**

Bubble Letter Generator is a plugin listed in the Claude marketplace, and its job is to turn text into bubble letters. It accepts four kinds of input: a single name, a list of names, a few words, or the alphabet. You could hand it one name such as "Maya", every name on a team list, a short phrase such as "Welcome back", or ask for the alphabet as a set of letters. The plugin's marketplace listing has an "Add to Claude" link that opens in a new tab.